Kenji builds a dashboard for a property-listing company that draws a dot on a saved screenshot wherever a browser action took place. He is unsure where the numbers are measured from and whether they match the picture.

In the browser toolset of the beta Messages API on the Claude platform, a point on screen is a `BetaBrowserCoordinateTarget`. It has `type: "coordinate"` and two numbers. `x` counts pixels from the left edge of the viewport, the visible area of the browser, and `y` counts pixels from the top edge. Both have a minimum of 0.

The point is given in viewport pixels, which is the same frame as a full-viewport screenshot. A target like this one therefore lands 120 pixels in from the left and 340 pixels down on such a screenshot:

```json
{"type": "coordinate", "x": 120, "y": 340}
```

Kenji can place his dot at those values on the full-viewport image.